**Connect workload** is the wizard on the Claude Console's Workload identity page, and issuers, service accounts or rules set up with it do not need to be rebuilt when an organization adopts infrastructure as code. List these Workload Identity Federation (WIF) resources through the Admin API endpoints, then import them into the infrastructure-as-code state instead of creating them again. In the Anthropic Python SDK, with an `org:admin` access token, the listing looks like this:

```python
import anthropic

client = anthropic.Anthropic()
for issuer in client.organization.federation.issuers.list(limit=20):
    print(f"{issuer.id}: {issuer.name}")
```